`ANTHROPIC_IDENTITY_TOKEN_FILE` holds the path where a GitHub Actions job stores its OIDC token so the `ant` CLI's `ant apply` can authenticate to the Claude API through Workload Identity Federation. Three more variables identify the federation rule, organization and service account. A step before the apply writes the token, requested with the audience `https://api.anthropic.com`.

```yaml
env:
  ANTHROPIC_FEDERATION_RULE_ID: fdrl_...
  ANTHROPIC_ORGANIZATION_ID: 00000000-0000-0000-0000-000000000000
  ANTHROPIC_SERVICE_ACCOUNT_ID: svac_...
  ANTHROPIC_IDENTITY_TOKEN_FILE: /tmp/gha-jwt
```

```bash
curl -fsS -H "Authorization: Bearer $ACTIONS_ID_TOKEN_REQUEST_TOKEN" \
  "$ACTIONS_ID_TOKEN_REQUEST_URL&audience=https://api.anthropic.com" \
  | jq -r .value > "$ANTHROPIC_IDENTITY_TOKEN_FILE"
```